**Attaching generated summaries to the right articles**

An editor batches one summary request per article through Claude's Message Batches API and plans to paste the first result under the first article, the second under the second, and so on. That plan can put summaries on the wrong stories, since batch results might not follow the order in which requests were submitted. The fix is to give each request a unique identifier, for example `article-0042`, and read it back from each result. That identifier is the `custom_id` field, and matching should always go through it.